**Q: I assume the cases and enforcement actions cited in a product-legal feature risk assessment are already verified, so I can send it straight to our GC?**

No. The feature-risk-assessment skill in Anthropic's claude-for-legal repository warns that any cases, statutes, regulations or enforcement actions in the assessment were generated by an AI model and have not been verified against a primary source. The warning applies especially to the Regulatory landscape and Precedent sections.

Before the document reaches a decisionmaker, check each citation in a legal research tool such as Westlaw, CourtListener or your firm's research platform. Look at three things: accuracy, good law status and current enforcement posture. The skill gives its reason in one sentence: "A risk assessment built on a fabricated enforcement action is worse than no assessment."